Channel naming patterns are what to look for when discovering a company's channel and team names in order to customize a plugin for it. The suggested search combines three terms, "standup" OR "engineering" OR "releases". That guidance is the channel/team names entry of `search-strategies.md`, which Anthropic's knowledge-work-plugins repository keeps in the cowork-plugin-customizer skill of the cowork-plugin-management plugin.